Suppose you want a Claude API agent that makes and publishes social media videos. It could process video with FFMPEG through a `bash` tool, produce images from prompts with `generate_image`, turn text into audio with `text_to_speech`, and upload the result to social platforms with `post_media`. Claude decides how to mix these pieces. Giving an agent tools that Claude can creatively put together like this is the best practice known as combinable tools.